**Q: Our gateway converts Anthropic requests to OpenAI chat completions. Web search should map across like any other tool, shouldn't it?**

It doesn't map. `web_search_20250305` is an Anthropic server tool, and chat completions has no equivalent for it. A gateway that serves Claude Desktop on third-party (3P) and translates between API formats has to handle this tool explicitly in its translation layer.

The layer has two jobs. It runs the search when the model requests one, and it emits `server_tool_use` and `web_search_tool_result` blocks in the response that it sends back. If you'd like working code to start from, ask your account team for a reference implementation.